"Which year do I discount the value beyond my forecast back from?" asks a finance student rebuilding a five-year valuation for a class project. The initiating-coverage skill in Anthropic's financial-services repository settles it in its Task 3 valuation workflow: the terminal value, which covers cash flows after the forecast, takes the same discount factor as the fifth and final year. WACC below means weighted average cost of capital.

```
PV of Terminal Value = Terminal Value / (1 + WACC)^5
```

Enterprise value is then the total present value of the projected free cash flows plus the present value of the terminal value. The workflow's worked example uses a 10.8% WACC: $6,175M × 0.5988 = $3,697M, where 0.5988 is also the factor for 2029. Adding the $1,372M of discounted forecast cash flows gives an enterprise value of $5,069M.